**Q: Our SOC runs third-party security tools. Am I right that Anthropic is trying to get Mythos 5 into vendor products like those?**

Yes. As of August 21, 2026, Anthropic was working with its cybersecurity technology and services partners to build Claude Mythos 5 into their products and services. Many of those partners had already built cyber products on Claude Opus that help security teams triage alerts, identify threats and remediate vulnerabilities faster. Anthropic argues that integrating Mythos-class models into tools defenders already run is the fastest way to reach the teams defending hospitals, utilities, financial systems and the software supply chain. It described the work as early at that date and expected it to expand over time.